Usage that happens on Monday can't be discounted by an offer accepted on Friday, since the discount only runs forward from acceptance. Two sequencing rules follow. An organization with an existing Amazon Bedrock private offer contacts its Anthropic or AWS account representative first and signs up afterward, which lets the discount apply from request one. An organization migrating with a private offer completes sign-up, then has the offer accepted. Both rules concern private offers on Claude Platform on AWS.